**I pull user preferences through the Compliance API, and the saved instructions for a few members no longer show up. Is my integration broken?**

It may be working as intended. As of January 5, 2027, the user preferences endpoint of Anthropic's Compliance API withholds the saved instructions of some members. The endpoint is in beta.

This affects how you read the results. When saved instructions are absent for a member, you can't conclude that the member has none, because the endpoint may be withholding them. The change is described as applying to some members and not to all. If your code assumes that this beta endpoint returns every member's saved instructions, update it to allow for the withheld ones.